**Q: I have a handful of ideas for improving my Claude prompt, XML tags among them. To save time, can I apply them all together and then rerun my tests?**

Apply them separately. Claude Academy's course Claude with Google Cloud's Vertex AI advises making one change at a time, evaluating its impact, and then deciding whether to keep the change or try a different approach. You might structure the prompt with XML tags first, run your evaluation, and look at how the scores moved before touching anything else. Working this way shows you which prompt engineering techniques work best for your specific use case, since each evaluation run measures the effect of a single change.